**Finding which Claude Code subagent raised an event**

In Claude Code v2.1.310 or later, a subagent's API events, tool events, `assistant_response` events and final `subagent_completed` event carry an identifier for that subagent in the OpenTelemetry export. Events from the main session and from in-process teammates don't have it. The attribute is `agent_id`. When matching events to trace spans, allow for a difference: an event value like `a3f2c1b4d5e6f7a80` may appear unchanged on the span, or with a label inserted after the first `a`, giving `acompact-3f2c1b4d5e6f7a80`.